An IT manager at an architecture practice is asked by the partners which of the firm's Microsoft apps Claude can actually reach, and by what mechanism. He needs a precise list before he answers.

The relevant product is the Microsoft 365 connector for Claude, which Anthropic announced on October 16, 2025. It is an MCP connector, and it links Claude to a user's Microsoft 365 account so that Claude can access three kinds of material: documents, communications and calendar. The connector works with four Microsoft products: SharePoint, OneDrive, Outlook and Teams. SharePoint and OneDrive supply documents, Outlook supplies email threads, and Teams supplies chats, channel discussions and meeting summaries. The manager can tell the partners that an administrator enables the connector for the organization first, and each person then authenticates with their own account.